An existing user profile saves a step: a platform onboarding someone who applies to Anthropic for Enterprise Frontier Safeguards (EFS) makes a new one only if none exists. If that customer serves Claude to customers of their own, the platform uses a pair of user profiles. A newly created profile takes the value `application`, which goes in `access_type`, written `--access-type` in the CLI, `AccessType` in C# and Go, and `accessType` in Java and PHP.